`shared/chain-seams.md`, in Anthropic's Small Business plugin, ranks time-zone errors by where they land. A wrong hour in a summary is embarrassing. The same bug in an outward action is not recoverable, and the guide names two cases: `hiring-screener` sending interview invitations and `lead-triage` blocking call time. In its words, "A candidate given the wrong interview hour is a candidate lost, and no apology fixes it."